**Telling creations, edits and deletions apart in memory history**

The history of a Claude Managed Agents (beta) memory store contains three kinds of event: a memory was created, a memory was changed, or a memory was removed. Each event is stored as a memory version, an immutable `memver_...` snapshot. The API labels the three cases `created`, `modified` and `deleted`, so an edit appears as `modified`. That label is found in the version's `operation` field.